**Briefing: Jamf's Claude Enterprise rollout in numbers**

Jamf is a large North American software company that manages and secures Apple devices for more than 70,000 customers worldwide. To bring AI to its entire workforce, it chose Claude Enterprise and procured it through AWS Marketplace. The figures below come from Anthropic's case study of the rollout.

- **Adoption.** Active usage among licensed employees reached 89% within eight weeks of the company-wide launch.
- **Breadth.** Jamf documented 285 use cases, spread across all 16 of its departments, and 98 of them were fully implemented. The case study says this happened without compliance exposure or ungoverned sprawl.
- **Seats.** The license count grew from 1,000 to 2,000 in two months.
- **Builders.** A total of 208 employees were actively creating and sharing reusable Claude Skills, among them people in HR, Legal and Enterprise Transformation.
- **Time.** HR's 21 implemented use cases alone saved an estimated ~838 hours per month.
- **Oversight.** An interactive AI Department Scorecard was built with Claude in roughly eight hours, and all 16 department leaders reviewed it weekly.

Two of these numbers carry conditions. The 89% rate is measured against licensed employees. The ~838 hours is an estimate that covers one department only, because the 15 other departments were still completing their documentation. HR led Jamf in implemented use cases and had 55 more in its pipeline.